**Q: I'm building an agent with Claude Managed Agents, plus a smaller app on the Messages API. Both need an MCP server that lives on our private network. Can I start using a tunnel right away?**

You need to request access first. An MCP tunnel gives Claude a path to a private Model Context Protocol (MCP) server, and the product that fits your projects is Claude Platform. MCP tunnels on Claude Platform are for apps and agents that you build with the Messages API or Claude Managed Agents, so both of your projects fall under it.

On Claude Platform the feature is in research preview, and using it requires requesting access to that preview. Claude Enterprise tunnels address a different audience, namely organization members who work in claude.ai.